**Welcome note for a new teammate: our Claude API optimization tools**

Hi Tomás,

You will inherit the Claude API integration next month, so here is how we use the claude-api skill when the numbers drift.

Start by naming the constraint that is hurting. If the invoice is the problem, run `/claude-api cost-optimize`. If users are waiting too long for responses, its sibling workflow `latency-optimize` is the one to pick.

The cost workflow is a whole-project pass. It looks at request shape, caching, loop structure, output, batching, effort and model, and it does so in a fixed sequence of steps. Step 0 settles the scope, the quality bar and the baseline. Step 4 hands over two deliverables, which are the cost profile and the changes. Expect it to ask you questions along the way, because it is interactive when context is missing or when a step would spend real money.

You will also see a `prompt-audit` subcommand. It reviews only the prompt surface, meaning prompts, skills and tool descriptions. That review is one piece of input-token hygiene, a "free win" in the sense that it lowers cost without lowering output quality. The cost workflow already runs the audit as part of its own pass, and the subcommand exists for the days when prompts are all you want examined.

One caution applies if you start trimming conversation history to save input tokens. Anthropic's cost guide and cookbook contain client-side pruning recipes, but those recipes do not account for preserved thinking. Check Anthropic's Preserved thinking page before adopting one, since that page decides which history edits are valid.

Regards,
Ingrid